**Q: My design has the MCP server firing its own JSON-RPC request at the client mid-task, and the client replying. That's allowed, right?**

Not under revision 2026-07-28 of the Model Context Protocol (MCP) specification. Servers MUST NOT initiate JSON-RPC requests, and clients do not send JSON-RPC responses. Requests travel from client to server, and responses travel from server to client.

If your server needs something from the client to complete a request, namely sampling, elicitation, or roots, use the Multi Round-Trip Requests pattern. The server answers the pending request with an `InputRequiredResult`, and the client retries that request with the matching `inputResponses`. The client's input arrives inside a request, so neither rule is broken.